**Honest worry: if I give Claude access to my Google account, will it fire off emails or trash files without telling me?**

Not by default. Outside Auto mode (the mode in which actions can run without asking), each action Claude takes on your behalf through the Google Workspace connectors needs your explicit approval. That covers sending, replying to, and forwarding Gmail messages, as well as sharing, moving, and trashing files in Google Drive. Claude asks before each one.

On Team and Enterprise plans, the organization's owners decide whether members may let these actions run without a prompt each time, so whether you can skip the prompt on those plans depends on what your owners allow.